**Q: Where did smart reports go? The GitHub contribution numbers and the thumbs buttons vanished too. Can an admin restore them? Claude Enterprise with our own key.**

All three are off in an organization that uses customer-managed encryption keys (CMEK):

- **Claude smart reports** are off regardless of your organization's settings.
- **Claude Code contribution metrics** from GitHub, which are in beta, are also off regardless of settings.
- **Response ratings** are off, so members can't give Claude's responses a thumbs up or thumbs down.

Changing organization settings won't bring back the two analytics features. Claude in Slack behaves the same way under CMEK: Claude declines requests there even if an admin turns the product on.